A tooling engineer's team uses a version control system other than git, and he wants Claude Code's `/diff` pane to show their changes. The `diff` mod supports this through hooks from another mod, a plugin that hooks the engine's events. A `vcs.detect` hook must name the system and a `vcs.diff` hook must answer for it. The pane then takes its rows from a stat-only answer and the hunks by path. With no hook's answer, it looks for git.

While the pane shows, it asks for the copy's `revision` every 30 seconds and after each turn. An `unknown` answer appears as `Diff unavailable` with its reason, and the next `/diff` chooses anew. Invisible characters are dropped from an answer's names, label and reason.